**Code w/ Claude 2026 Tokyo was held mostly in Japanese, correct?**

No, it was the other way around. Sessions at Code w/ Claude 2026 Tokyo ran primarily in English, and some were given in Japanese. The Japanese-language ones were marked on the agenda as "presented in Japanese." Examples include "The last mile is the spec" by Hitoshi Tsuyuki and Sumiki Hori of Tsukumo Labs Inc., and "Code less, query more with sub-agents and data" by Kenta Yamamoto of primeNumber Inc. Live simultaneous interpretation was available in both directions, English to Japanese and Japanese to English, throughout the event. Office hours were held in English.